**Reviewing stacked branches in one run with Claude Code**

A developer whose branch is stacked on other branches can have Claude Code review all of them at once instead of one by one. The findings are sorted by branch, and each one can be posted to its own branch's pull request. Version 2.1.352, released December 17, 2026, introduced this as the `--stack` option of `/code-review`, and `--comment` is the flag that routes findings to the pull requests.

```
/code-review --stack --comment
```